**Updating the agent about a subagent's long call**

Say a subagent called your custom tool, the work is half done, and you want the agent to know. In Claude Managed Agents sessions with async tools (beta), the tool can't pass that along itself, because its call allows only one result. Expect the primary thread, not the subagent, to read your update. The way to deliver it is a message to the session, sent as a `user.message` event.